**Q: Where do I register a callback for "user disconnected" events in Sign in with Claude?**

Don't plan around one: Anthropic doesn't notify your app when a sign-in connection ends. A sign-in connection is the lasting link between your app and a user's Claude account, made when the user approves offline access. Once it ends, the refresh token stops working at once, and your app sees an `invalid_grant` error the next time it tries to refresh that user's tokens.

Put your handling in the refresh path. On `invalid_grant`, mark the user as signed out and have them sign in again with offline access. If tokens live on each device, let the user begin that sign-in, since it ends their tokens on other devices. Sign in with Claude is in beta, so endpoints and behavior can change.